Sett, which builds AI-powered playable ads, sells to game studios that spend hundreds of thousands to millions of dollars a month on user acquisition. These studios run campaigns on Meta, AppLovin, Unity and Google, and they need dozens of playable ads every month simply to learn which concepts perform well enough to put more ad spend behind. Anthropic's case study notes that they had tried agencies and larger internal teams, and neither produced enough creative diversity to find winners consistently.